**I'm new to Secret Manager. Which secrets do I have to create for Claude apps gateway on Google Cloud, and where does each value come from?**

The Google Cloud worked example for Claude apps gateway, which is not a supported production deployment, creates four:

- `gateway-jwt-secret` is the JWT signing key, generated with `openssl rand -base64 32`.
- `gateway-oidc-client-secret` comes from your OAuth client in Google Cloud Console.
- `gateway-postgres-url` holds the connection URL for the Cloud SQL database.
- `gateway-config` contains the complete `gateway.yaml` configuration file.

Creating them isn't enough. The gateway runs as the `claude-gateway` service account, and that account must be granted `roles/secretmanager.secretAccessor` before it can read any of the four.